**Weather bot in Python, using the Claude tool runner. After the lookup returns, I want to tell Claude to answer in one sentence. Where does that message go?**

Append it after the tool result, inside the loop. Because `append_messages()` stops the tool runner (beta) from doing its own append for that iteration, you pass three items: Claude's message, the tool response, and your follow-up. Here `get_weather` is a tool defined with `@beta_tool`.

```python
runner = client.beta.messages.tool_runner(
    model="claude-opus-5-6",
    max_tokens=1024,
    max_iterations=10,
    tools=[get_weather],
    messages=[{"role": "user", "content": "What's the weather in Lisbon?"}],
)

for message in runner:
    if message.stop_reason != "tool_use":
        continue

    tool_response = runner.generate_tool_call_response()
    if tool_response is not None:
        runner.append_messages(
            message,
            tool_response,
            {"role": "user", "content": "Answer in one sentence."},
        )
```

The `tool_use` check matters because `generate_tool_call_response()` runs the calls. Other turns leave state untouched so the loop exits, and `max_iterations=10` bounds it.